# Comparison: the general tool use block and a toolset member block

The Claude beta Messages API from Anthropic defines `BetaToolsetToolUseBlock` as a union of three types: `BetaBrowserToolUseBlock`, `BetaComputerToolUseBlock` and the general `BetaToolUseBlock`. A toolset is a single `tools[]` entry that declares a family of tools, such as the browser or computer family. The table sets the general block beside one specific member, `BetaComputerKeyToolUseBlock`, which represents a key press.

| Field | `BetaToolUseBlock` | `BetaComputerKeyToolUseBlock` |
|---|---|---|
| `type` | `"tool_use"` | `"tool_use"` |
| `id` | string | string matching `^[a-zA-Z0-9_-]+$` |
| `name` | string of at least 1 character | `"key"` |
| `input` | `map[unknown]` | `BetaComputerKeyInput` |
| `toolset_name` | optional string or null | `"computer"` |
| `caller` | optional | optional |

The general block leaves its `input` open as a map. The key block fixes the shape: `text` holds the key or key-combination to press, and an optional `repeat` gives the number of presses, from 1 to 100, with 1 as the default.

The two blocks also treat `toolset_name` differently. On the general block it is optional, and for a toolset member tool_use it gives the toolset family in 1 to 64 characters that match `^[a-zA-Z0-9_-]+$`. On the key block it always reads `"computer"`.

Both blocks may carry `caller`, whose possible types are `BetaDirectCaller`, `BetaServerToolCaller` and `BetaServerToolCaller20260120`. Those three make up `BetaToolUseCaller`, the union that identifies the invoking party as the model itself or a server tool acting on its behalf.